# Decision Guide: Putting Zoom in an App, or an App in Zoom

This guide follows the routing in `zoom-general`, a reference skill of the partner-built Zoom plugin for Claude in Anthropic's knowledge-work-plugins GitHub repository. The names in code font are skills of that plugin.

**Does the app run inside a Zoom meeting?** Use `zoom-apps-sdk`, and add `zoom-oauth` for the general In-Meeting Apps case. Two more specific cases list `zoom-apps-sdk` alone: Immersive Experiences, which are custom video layouts made with the Layers API, and Collaborative Apps, which keep real-time shared state in meetings.

**Is it a web app that shows a real Zoom meeting in a custom video UI?** Build it with Meeting SDK Component View, using `zoom-meeting-sdk-web-component-view` plus `zoom-oauth`. The skill's routing matrix says not to send this request to `zoom-video-sdk`.

**Does it embed a Zoom meeting in a cross-platform app?** The framework decides the skill:
- An iOS/Android app in React Native uses `zoom-meeting-sdk-react-native` plus `zoom-oauth`.
- A desktop app in Electron uses `zoom-meeting-sdk-electron` plus `zoom-oauth`.

**Is it a custom mobile video session and not a Zoom meeting?** The Video SDK skills apply, because `zoom-general` reserves the Video SDK for custom session products:
- Flutter uses `zoom-video-sdk-flutter` plus `zoom-oauth`.
- React Native uses `zoom-video-sdk-react-native` plus `zoom-oauth`.

React Native appears under two answers, so the framework alone does not settle the choice there. A React Native app that embeds a meeting takes the Meeting SDK skill, and one that builds its own video session takes the Video SDK skill.